A template cannot be chosen until it is clear what kind of legal inquiry is being answered. When a user runs the command with the inquiry type missing, Claude is instructed to ask what type of response they need and to display the categories on offer. An ambiguous type gets similar handling: list the categories and request clarification. This is Step 1, "Identify Inquiry Type", of the legal-response skill, invoked as `/legal-response` in Anthropic's legal plugin.